**The GitLab plugin for Claude Tag**

A GitLab plugin tells Claude how to call the GitLab API and adds ready-made workflows. If the organization's plugin library includes one, an admin adds it in the places where the GitLab connector applies. The plugin is not a requirement for Claude Tag: the GitLab connector works without it, so an organization whose library has no such plugin can still use GitLab.